**I've heard `onShareNetworkStatusChanged` is deprecated in the Zoom Video SDK's Windows delegate. Is that so, and what other network events are there?**

That's right: the Zoom plugin's Windows reference for `IZoomVideoSDKDelegate` still includes `onShareNetworkStatusChanged` but marks it deprecated. The other network callbacks include `onUserVideoNetworkStatusChanged` for video network status, `onUserNetworkStatusChanged` for the status of a specific `ZoomVideoSDKDataType`, and `onUserOverallNetworkStatusChanged` for a user's overall status. Proxy and certificate events are covered by `onProxyDetectComplete`, `onProxySettingNotification` and `onSSLCertVerifiedFailNotification`, the last firing when SSL certificate verification fails.

```cpp
void onUserNetworkStatusChanged(ZoomVideoSDKDataType type,
                                ZoomVideoSDKNetworkStatus level,
                                IZoomVideoSDKUser* pUser) override {
    // Called when network status changes for specific data type
}
```